A candle seller has three Monday questions: what her email tool can do for a spring campaign, how much stock is left online, and what her card system shows for refunds.

The connector notes in Anthropic's small-business plugin give a required shape for each. Mailchimp's `get_capabilities` needs both `user_request`, which is her goal in words, and a `category` from its enum. The reply is presented verbatim, per the connector's own instruction.

Shopify's `get-inventory-levels` accepts one `productId` per call and has no bulk read. The notes say to loop over the products the run needs and, if the catalog is large, state how many were read.

Square's `get_service_info` and `get_type_info` fail when called bare. They need a `service` string first, such as `payments`, `refunds`, `inventory` or `customers`. Then `make_api_request` runs against that service.